Dashboards and saved queries that report compaction token usage had a reason to change on December 16, 2026. API tracing on Claude Platform began covering compactions in Managed Agents sessions that day, and it put each compaction's model and token usage on the spans of the model requests behind it. Queries pointed at the compaction span, `anthropic.compaction`, for either value had to be updated.